**Porting our Fable 5.2 service to Bedrock: does the fallback config come along?**

*Our Go code sets `Fallbacks` against the Claude API today. I plan to change only the client options.*

Plan on changing the fallback mechanism too. The server-side `Fallbacks` parameter, a beta feature that lets a second model re-serve a request Claude Fable 5.2 declined, is documented for just two platforms: the Claude API and Claude Models on Google Cloud (Anthropic managed). Everywhere else, the Claude Go SDK's answer is the client-side middleware in `lib/betafallback`, registered as `option.WithMiddleware(betafallback.BetaRefusalFallbackMiddleware(...))`.

Watch the order during the port. With a `bedrock.With...` or `vertex.With...` option, the middleware goes into `anthropic.NewClient` before that option. Placed after it, or passed on a single call, it silently does nothing.